**Runbook review: a retry rule that is too broad for Refresh failures**

A teammate proposed this line for our runbook on linked cloud accounts, meaning the AWS accounts, Google Cloud projects, and Azure subscriptions that we link in Anthropic's Verification Portal:

> If **Refresh** doesn't link our Claude Platform organization, wait a few minutes and click **Refresh** again.

**Comment 1: the rule fits one message out of two.** **Refresh** has two messages for a Claude Platform organization that it doesn't link. Waiting and refreshing is the remedy for “No Claude Platform organization was found for this account” alone, and only when the organization was created recently. Please add both the message text and that condition.

**Comment 2: the other message needs its own entry.** If the portal says “The Claude Platform organization on this account is already managed under another Verification Portal profile”, a delay isn't the remedy. The person on duty either signs in as an admin of that organization or contacts Anthropic support at https://support.claude.com/en/articles/9015913-how-to-get-support.

**Comment 3: there is no escalation path.** Readers need somewhere to go when troubleshooting runs out. For a linking problem on any of the three clouds, they have two options, which are our Anthropic account team and Anthropic support at the same address.

**Suggested replacement:**

> Read the **Refresh** message. For “No Claude Platform organization was found for this account” on a recently created organization, refresh again in a few minutes. For the “already managed” message, use an admin sign-in for that organization or go to Anthropic support. Take anything unresolved to the account team or support.